An in-house IP counsel reviewing a screening memo on a beverage name thinks several of the flagged conflicts are a stretch. She wonders why the tool leans toward raising too much.

The lean is deliberate in the `clearance` skill of the `ip-legal` plugin, in Anthropic's anthropics/claude-for-legal repository. The skill calls its first-pass disclaimer "the loudest guardrail in the plugin" and explains it with two kinds of door. Under-calling a trademark conflict is a one-way door: a logo on trucks, a product launched, a TM application filed, all with a problem underneath. Over-calling is a two-way door, because the attorney narrows the list in review. The skill therefore tells Claude, "Stay on the two-way door side," which means erring toward over-calling. Her task with the memo is the one the skill expects: strike the weak flags and pursue the strong ones.